**Q: Grader gives one score per response. How do I get one number for the whole prompt?**

Average them. In a prompt evaluation workflow for Claude, the grader scores the quality of each response, typically from 1 to 10. The average of all those scores is the overall performance metric for that version of the prompt.

The Claude Academy course on Claude with Amazon Bedrock shows this with three test questions. Claude's responses were graded 10, 4 and 9, and the course gives their average as 7.66. That figure is the baseline score for the first prompt version. After you revise the prompt and rerun the evaluation, you compare the new average against it.